**Can a company's existing CA be reused for the Agent Proxy?**

A team that already operates a corporate root or intermediate certificate authority should not reuse it when setting up Claude Code's self-hosted Agent Proxy (public beta). Setup calls for fresh certificate authorities that nothing other than the proxy uses. Two are needed, so creating only one leaves the setup incomplete. The first is called the interception CA and the second is called the serving CA. On a Linux VM, their certificates end up as `interception-ca.crt` and `serving-ca.crt` in `/etc/agent-proxy`.